**Lab exercise: asking the Claude Models API what a model accepts**

The Models API, part of the Claude API, describes models through two endpoints. Fetch the list and one record, then work through the tasks.

```
GET /v1/models
GET /v1/models/claude-sonnet-5-5
```

**Task 1. Sort the list into families without splitting ID strings.**
*Answer:* Group on `line`, a field added on October 1, 2026 that names the model line a model belongs to. Claude Opus 4.5 and Claude Opus 4.6 both reported `opus`. Leave room for an ungrouped bucket, because a model outside every line reported `null`.

**Task 2. Find out whether thinking can be switched off.**
*Answer:* Read `capabilities.thinking.types.disabled`. Introduced on October 5, 2026, it reported whether the model accepts `thinking: {type: "disabled"}`. The check matters for the record you fetched. When Claude Sonnet 5.5 launched on September 28, 2026, a request that wanted no up-front thinking had to send a different value, and only at `high` effort or below:

```json
"thinking": {"type": "between_tools"}
```

**Task 3. Decide whether to offer web search.**
*Answer:* Look under `capabilities.server_tools`, which arrived on October 6, 2026 and covered acceptance of the web search tool and the code execution tool.

**Task 4. A classmate reads `capabilities.code_execution` before adding the code execution tool to a request. Is that the right field?**
*Answer:* No. The top-level field reported whether code can call the other tools in the request. Acceptance of the code execution tool itself was reported one level down, in `capabilities.server_tools.code_execution`.